After a Claude prompt cache entry expires, the data behind it is promptly deleted. That data consists of cryptographic hashes and KV cache representations, held in memory for the length of the cache TTL (its lifetime). Neither the prompts nor Claude's outputs are stored. Prompt caching, the feature that works this way, is eligible for zero data retention (ZDR), with the exception that Covered Models are subject to restrictions.